A failed start of a self-hosted Claude Managed Agents 0.20.0 server can come from a log export value that the release doesn't accept. The server runs with `otlp`, `console`, or `none` and refuses to launch on anything else. Since 0.18.0 paid no attention to this setting, an earlier successful start on that release doesn't show that the value is valid. The place to look is `OTEL_LOGS_EXPORTER`, which you can correct or, if no log export is wanted, unset.